# A single-agent-loop session in order

The single-agent-loop skill is the Claude Code skill in Anthropic's single agent loop kit, which moves a multi-agent system toward one agent loop. It stops at the same points every time. Each stop is a short check-in containing what it found, what it recommends and one question for the user.

**Setup.** The user clones `https://github.com/anthropics/single-agent-loop-kit` and copies the `skill` folder to `<your repo>/.claude/skills/single-agent-loop`. With Claude Code open in the agent repo, the user says `Run the single-agent-loop skill.`

**Audit, then a stop.** The audit comes first. The skill shows a verdict for each subagent, one of fold, merge, call as a tool, or keep, and the user corrects anything it got wrong.

**Building an eval, if needed.** An eval is the set of tasks that scores the system, and none is required at the start. If there is no eval, or none that tests the whole system, the skill asks for a safe way to run the system on a test request and for some real requests. It drafts about ten tasks, and the user corrects what done means for each before they run.

**Before any paid run, a stop.** This check-in includes a token estimate.

**Baseline, then a stop.** The baseline is the score of the system as it is today.

**Changes, with a stop after each.** The skill works the plan one change at a time. Every change gets its own eval run and a comparison, and the user decides whether it stays.